`FileMetadata` and `FileUploadParams` share the package `com.anthropic.models.files` in the Anthropic Java SDK. The first describes a file stored in the Claude Files API, and the second carries the parameters of an upload. `DocumentBlockParam`, the document block through which a message refers to an uploaded file, lives elsewhere, in `com.anthropic.models.messages`. These imports go with `client.files()`, which is out of beta and needs SDK 2.56.0 or later.

```java
import com.anthropic.models.files.FileMetadata;
import com.anthropic.models.files.FileUploadParams;
import com.anthropic.models.messages.DocumentBlockParam;
```